Spanish or Portuguese courses, evening schedule only, plus anything that was never given a language: a language school's developer needs Claude costs for exactly that slice and has been discarding rows in code.

A project tag filter in the Usage and Cost Analytics API expresses it directly (beta, header `analytics-usage-cost-2026-08-24`):

```
tags[claude_project][language][]=Spanish
tags[claude_project][language][]=Portuguese
tags[claude_project][language][]=
tags[claude_project][schedule][]=evening
```

Values for the same key combine with OR, and different keys combine with AND, so usage must match `schedule` and any one `language` entry. The empty entry selects usage that has no value for the tag. With the SDK or the `ant` CLI, an empty string as the value does the same. One request can filter by up to 20 tag values in total, and more returns a `400` error. These keys and values can appear in request logs.